**Where to find the charges for `auto` evaluations**

The `auto` permission policy lets a tool call run, wait for approval or be denied, and evaluating the call can involve additional work. Claude Managed Agents on Amazon Bedrock (beta) can send extra model requests to perform that evaluation. AWS operates and bills the service on Amazon Bedrock, and it explains how those requests are charged in the Charges section of [AWS's guide to Claude Managed Agents](https://docs.aws.amazon.com/bedrock/latest/userguide/claude-managed-agents-bedrock.html).